**Settings** lets an organization turn off some, but not all, of the Claude Platform features whose data is outside customer-managed encryption keys (CMEK). Those features stay available under CMEK, and Anthropic's key encrypts their data. Claude Console feedback has no such switch. It consists of ratings and comments that members choose to send using the **Feedback** option, and no setting turns it off.